**Downloading an hour of Claude's outbound requests**

A site reliability engineer sees a traffic spike on an internal service between 2 and 3 p.m. and wonders whether Claude Tag contributed to it. She asks an Owner of the Claude organization for help, since the **Activity** page opens for Owners.

Its **Network events** tab provides an hourly JSON export of the outbound requests Claude made through Agent Proxy. The Owner opens `claude.ai/admin-settings/claude-tag/audit`, switches to that tab, selects the date and hour, and downloads the file.

The engineer has to read the file with its limits in mind, because the export is best effort. Some Git and MCP traffic isn't included, and a request can go through without getting an entry. An hour with no matching entry therefore doesn't show that Claude made no request, so she also checks the service's own audit log.